**The environment key error points somewhere else**

The environment key is what the error message names when a sandboxed worker for self-hosted Claude Managed Agents (beta) has neither a usable work item secret nor that key. The worker exits and runs no tool calls. Do not put the key into the sandbox: it reaches every session in the environment, and the agent's commands can read the worker's variables. Make two checks instead. Confirm that the worker's version supports running on the secret alone, and confirm that the secret, normally passed as `ANTHROPIC_WORK_SECRET`, actually arrives in the sandbox.